Halfway through a risk review of a children's product, an attorney's search for relevant regulatory precedent returns almost nothing. He wants to know what his choices are.

For thin legal research coverage, the feature-risk-assessment skill in Anthropic's product-legal plugin (claude-for-legal repository) tells Claude to state how many results came back and from which tool, then offer four options, using this wording:

```
The search returned [N] results from [tool]. Coverage appears thin for [regime / precedent]. Options: (1) broaden the search query, (2) try a different research tool, (3) search the web — results will be tagged `[web search — verify]` and should be checked against the issuing authority before relying, or (4) flag as unverified and stop. Which would you like?
```

If he picks the web search, each result carries the tag and needs checking against the issuing authority before he relies on it.